# Walkthrough: from a design to a Code session

This walkthrough follows a wireframe made with the Design feature in Claude Desktop on third-party (3P) into the **Code** tab. It assumes that the user has Code sessions on the computer.

**Hand the design off.** Open the design's menu and click **Hand off to Claude Code**. The **Code** tab opens with a prompt that asks Claude to build the design. If the wireframe belongs in a different tool, Claude Desktop 20.10192.0 or later can send a design to some other apps. Slide decks have neither option.

**Comment while you build.** Send a comment to Claude with **Send to Claude** or `@claude`. In 20.3155.0 or later, a comment sent while the design is open beside a Code session goes to that session. Otherwise the destination is the chat or task that the design was last open beside, or else the one that made it. When neither is available, a comment sent from the design's own page starts a new task, unless the Claude tab is off.

**Expect an approval for replies.** Claude asks before it replies to a comment thread in a Code session, although it can reply without asking in a chat, a task, or a scheduled run in the Claude tab. Marking a thread as resolved needs no approval.

**Read the approval buttons.** In 20.3155.0 or later, in **Manual** mode, Claude asks before it creates a design or saves files to one in Code, and the user can choose **Always allow**. Where an admin has set `mcpPersistentAlwaysAllowEnabled` to `false`, Code offers **Allow for this session** instead, and the **Allow for this task** choice is removed from tasks.